**Questions from a team leaving the `files-api-2025-04-14` beta header**

*Do we still need a beta header to upload files to Claude?*
No. The Files API, which stores files for use in Messages API requests, has left beta. Python code calls `client.files` and sends no beta header, and older code that sends `files-api-2025-04-14` can be moved off it.

*Does any installed SDK version work?*
Only the `anthropic` Python SDK at 0.124.0 or later supports this form, so check the pinned version first.

*What does a plain upload look like now?*

```python
import anthropic
from pathlib import Path

client = anthropic.Anthropic()

uploaded = client.files.upload(
    file=("budget.pdf", open("budget.pdf", "rb"), "application/pdf"),
)
print(uploaded.id, uploaded.size_bytes)
```

`uploaded.id` is the file ID, and `uploaded.size_bytes` is the size in bytes. The shorter `client.files.upload(file=Path("budget.pdf"))` uploads the file as well.

*And a file that should be temporary?*
Add `expires_in_seconds` and read the resulting expiry time from the returned object. This one lasts a day:

```python
temporary = client.files.upload(
    file=Path("budget.pdf"),
    expires_in_seconds=86400,
)
print(f"Expires at: {temporary.expires_at}")
```

Expiry does not guarantee deletion, so consult the File expiration topic in the Files documentation before counting on it for data handling.

*Does anything come back differently without the header?*
The `expires_at` field does. Through `client.files` with no beta header, a file that never expires reports `expires_at` as `None`. A request carrying `files-api-2025-04-14` receives the field only when an expiry was set. After the move, the test for a file with no expiry is `uploaded.expires_at is None`.